Before each run of his architecture-review skill, Kwame switches models by hand in Claude Code, then switches back for everyday edits. He would rather the skill carry that choice itself.

The `model` field in the `SKILL.md` frontmatter sets the model for the turn in which he runs the skill with `/name`, here `/architecture-review`. It accepts the same values as the `/model` command, or `inherit` for the active model.

The field doesn't always change the model. When Claude runs the skill itself, rather than Kwame typing the command, the session keeps its model. The same can happen in plan mode, in auto mode, or under model restrictions. If the skill also sets `context: fork`, which runs it in a forked subagent, the value becomes that subagent's per-invocation model instead.